The `rbac_group_id` filter changes how the Claude API's beta Get Activity Summaries endpoint (`GET /v1/organizations/analytics/summaries`) builds its results. The entire day series is limited to members of the matching RBAC (role-based access control) groups and is re-aggregated from member-level activity. Org-wide seat and invite fields are null on these scoped rows, and so are the adoption rates derived from them. The endpoint needs a Claude Enterprise plan and an API key with the `read:analytics` scope.